**Why a user-level Claude Desktop policy value can be ignored**

A per-user policy value for Claude artifact apps (beta) can lose out to a computer-wide one on either platform. On Windows, values under `HKCU` stop counting as soon as any Claude value exists in `HKLM`, which is why every Claude key belongs in `HKLM\SOFTWARE\Policies\Claude`. On macOS, a user-level profile is overridden when a computer-level profile sets the same key, and admins should deploy the keys in a computer-level profile with the domain `com.anthropic.claudefordesktop`.